**Comparing file counts to guess when a menu export is done**

A restaurant group's developer decides that an agent's menu files are ready when two consecutive file listings have the same length. On a self-hosted Claude Managed Agents server, the preview event `session.files_synced` gives a direct answer: it is sent when a turn's outputs finish copying. With the Python SDK, after the turn ends:

```python
client = Anthropic()
session_id = os.environ["SESSION_ID"]
betas = ["managed-agents-2026-04-01", "self-hosted-files-2026-12-09"]
event_types: list = ["user.tool_result", "session.files_synced"]

for _ in range(60):
    events = client.beta.sessions.events.list(
        session_id, types=event_types, order="desc", limit=1, betas=betas
    )
    if events.data and events.data[0].type == "session.files_synced":
        break
    time.sleep(5)
```

Each request fetches a single event of the two listed types. Until the sync finishes, that event is the last tool result. Sixty checks at 5-second intervals cap the wait at 5 minutes, which matters because a turn that changed no outputs never yields the event. If the loop runs out, copying might still be under way.